**The "not yet met" and "met" verdicts of `/goal`**

"Not yet met" and "met" are two of the verdicts that the evaluator model can return after a turn when a Claude Code `/goal` condition is active. On "not yet met", Claude keeps working and treats the evaluator's short reason as guidance for its next turn. On "met", Claude Code clears the goal and writes the outcome into the transcript: either the goal was achieved, or it ended at a limit written in its condition.